**Q: Our company runs several Claude Enterprise organizations under one parent, and outside invitations are disabled. Can I still share an artifact with a colleague in a sister organization?**

Yes, in beta on Enterprise plans, provided an Owner turns on **Email invitations within your parent organization**. It works even while **Email invitations outside your organization** is off.

Invite them from the artifact's Share menu, typing the complete work address, since colleagues in other organizations aren't suggested as you type. The address must be at a domain your company has verified. When this is the only setting allowing invitations, the Invite option is labeled "Within your parent organization," and Claude refuses any other address. If it doesn't work, ask your admin whether the setting is on.